Local branches whose counterparts have been deleted from the remote show up marked [gone], and some of them may still have a worktree attached. Clearing them from Claude Code takes one slash command, which finds the marked branches, removes each associated worktree first, deletes the branches second and gives feedback on the result, including when nothing needed removing. It covers ordinary branches as well as worktree branches, and Anthropic's Commit Commands Plugin names it `/clean_gone`.